Three Steering groups in the Model Context Protocol (MCP) community were proposed as Interest Groups, the discussion-oriented type that works to define problems: Transports, Security and Auth. For Security, a Security Best Practices Working Group was raised only as a possibility. Auth was paired with four named Working Groups, which were tool-scopes, profiles, improve-devx and client-registration. The proposal that suggested this arrangement was SEP-1302, created on 2025-08-05, which has Final status and does not reflect later changes.